Aisha coordinates volunteers for a food bank. The drivers use WhatsApp, the board uses Slack and the donors prefer email, so she keeps pasting Claude's drafts from one app to another on her Android phone.

Claude on Android removes the pasting, on any Claude plan. It can draft messages for her default messaging app or for third-party apps such as WhatsApp, Slack and Messenger. It can also compose emails that open directly in the phone's email app with the content pre-filled. She might ask, "Draft a message to the drivers about Thursday's earlier pickup," tap the message card that Claude shows, review the text in the app and send it.

One limit applies: Claude does not have direct access to her contacts. She shouldn't count on Claude to look up a driver's number or a donor's email address in her address book.